Editing a 400-page novel happens in bursts. The developer of a manuscript tool watches authors work for an evening, vanish, and return, and he has sketched a database table to hold the agent's chat log and working files between visits.

With Claude Managed Agents, in beta, the service keeps that state for him. A session, meaning a running agent instance within an environment, is long-running and resumes cleanly after a pause. Its conversation history, sandbox state, and outputs are stored server-side, so the returning author's next message goes to the same session as a new event.

That storage has a consequence: transcripts persist until you delete them, which can be done at any time through the API. It is also why Managed Agents is ineligible for HIPAA and for Zero Data Retention, apart from the ZDR exception for self-hosted Managed Agents under Legacy ZDR.